Someone who already has a recording of their own voice and a separate accompaniment track may want the two combined into one file with the levels adjusted. The Claude marketplace lists a plugin for this job, which it calls a vocal arranger, and the mixed audio ends up in the person's MegaScenes library. Both the voice and the accompaniment come from the person, since the plugin produces neither speech nor music from a prompt. The plugin is Song Generator, by MegaScenes.